Which sales region earned the most revenue: West, East or Central? Answering takes several database queries plus an aggregation, and claude-opus-5-6 can do both from code. It needs the code execution tool and the definition below, where `sql` is a required string and the description announces rows as JSON objects. Passing these to `client.messages.create` in the Anthropic Python SDK with `max_tokens=4096` reproduces the quick start for programmatic tool calling on the Claude API.

```python
tools = [
    {"type": "code_execution_20260120", "name": "code_execution"},
    {
        "name": "query_database",
        "description": "Execute a SQL query against the sales database. Returns a list of rows as JSON objects.",
        "input_schema": {
            "type": "object",
            "properties": {
                "sql": {"type": "string", "description": "SQL query to execute"}
            },
            "required": ["sql"],
        },
        "allowed_callers": ["code_execution_20260120"],
    },
]
```